**If I stream, can I forget about timeouts?**

*I read that streaming gives timeout protection, so I took timeouts off my checklist for our Claude integration in Python.*

Put them back. Setting timeouts appropriate for your application is a best practice for code that streams Claude API responses, and the right value depends on what your application needs.

Streaming and timeouts are two separate recommendations. Streaming with `.get_final_message()` gives timeout protection and avoids the Python SDK's `ValueError` on non-streaming requests estimated to exceed about 10 minutes. Deciding how long your own application should wait remains your job. Pair your timeouts with handling for partial responses, since an interrupted stream may leave you with incomplete content.